**I thought MCP servers were always web services with a URL. How would Claude Code use one that needs my own files or browser?**

Model Context Protocol (MCP) servers can be hosted at a URL, but they can also run on your computer. A local stdio server is a program that Claude Code starts as a subprocess on your machine, with no URL involved. Choose this type for tools that need local resources, such as a browser, your filesystem, or a database socket.

You register it with the command that starts it. The Playwright MCP server, which gives Claude a browser and requires Node.js 18 or later, is an example:

```bash
claude mcp add playwright -- npx -y @playwright/mcp@latest
```